**Do adding and removing point at a tool differently, or is it one format?**

*Python, Claude Sonnet 5.6, mid-conversation tool changes beta.*

One format serves both. In this Claude API beta (header `inline-tools-2026-09-15` or `mid-conversation-tool-changes-2026-07-01`), the block's `tool` field holds a reference object, `{"type": "tool_reference", "name": "get_weather"}`, and only the outer block type differs:

```python
{"type": "tool_removal", "tool": {"type": "tool_reference", "name": "get_weather"}}
{"type": "tool_addition", "tool": {"type": "tool_reference", "name": "get_weather"}}
```

Each block goes in the `content` of a `{"role": "system", ...}` message appended to `messages[]`. The rules around them do differ. A tool added by reference must already be declared in `tools[]`, with `"defer_loading": True` if it starts hidden. A message carrying `tool_removal` must come immediately before an assistant message or be the last entry in `messages`.